Jun hand-copies every tool definition from his team's server into his Kotlin chatbot so that Claude knows what it can call, and the copy goes stale whenever a tool changes.

The Kotlin client in the Model Context Protocol (MCP) "Build an MCP client" tutorial asks the server instead. After connecting, it calls `mcp.listTools()` on the MCP Kotlin SDK client and converts each result into an Anthropic Java SDK tool, stored in `tools`, a `List<ToolUnion>` that is passed to Claude:

```kotlin
val toolsResult = mcp.listTools()
tools = toolsResult.tools.map { tool ->
    ToolUnion.ofTool(
        Tool.builder()
            .name(tool.name)
            .description(tool.description ?: "")
            .inputSchema(
                Tool.InputSchema.builder()
                    .type(JsonValue.from(tool.inputSchema.type))
                    .properties(tool.inputSchema.properties?.toJsonValue() ?: EmptyJsonObject.toJsonValue())
                    .putAdditionalProperty("required", JsonValue.from(tool.inputSchema.required))
                    .build(),
            )
            .build(),
    )
}

private fun JsonObject.toJsonValue(): JsonValue {
    val mapper = ObjectMapper()
    val node = mapper.readTree(this.toString())
    return JsonValue.fromJsonNode(node)
}
```

A tool without a description gets an empty string. The helper converts a kotlinx.serialization `JsonObject` to an Anthropic SDK `JsonValue` using Jackson.